**Getting the server's JSON-RPC error code out of a failed Inspector run**

*Do I have to regex the `message` string to get the real JSON-RPC code, or the OAuth error name?*

No regex is needed for either. The MCP Inspector CLI writes a one-line JSON error envelope to stderr on a non-zero exit, and some envelopes lift structured fields out of `message` so that a script can branch on them.

When `code` is `server_error`, meaning the server answered with a JSON-RPC error, the envelope carries the server's `jsonRpcCode`. It also carries `jsonRpcData` when the server sent that.

When `code` is `oauth_error`, meaning the authorization server returned an OAuth error, the envelope carries `oauthError` and `oauthErrorDescription`.

Check `code` first, then read the fields that go with it.